**Gating deploys and payments in your own code**

Picture an agent with a slow test tool and a deploy tool, where deploying should happen only after the tests pass. If your application has replied that the tests are still running, Claude can request the deploy before their outcome is known. The same holds for a payment that awaits approval. Your code has to enforce the condition itself. This risk comes with async tools in the Claude API, the feature on supporting models that answers a slow custom tool call with a running result and sends the output later.